**An error dashboard that shows zero refusals**

Monitoring that counts failed HTTP calls and failed batch results will report nothing when Claude declines a request. The Claude API treats a refusal as a successful exchange: status 200 for a direct request, result type `succeeded` for a batch request. A team that wants an accurate count has to look inside those successful results, where a declined request is marked by the value `refusal` in `stop_reason`.